**Bun in the Email Agent demo**

Bun is the runtime that the `CLAUDE.md` project file of the Email Agent demo instructs Claude to use at all times in that project. The demo, an email client for local development only, belongs to Anthropic's `claude-agent-sdk-demos` GitHub repository. Its `email-agent/CLAUDE.md` contains this rule:

```
- always use bun in this project
```

The demo's README shows the Bun commands for installing dependencies and running the application:

```bash
bun install
bun run dev
```